**Onboarding letter: your first thinking request with the Claude API in TypeScript**

Welcome to the team. Before your first ticket, install `@anthropic-ai/sdk`, make `ANTHROPIC_API_KEY` available in your environment, and run this script against Claude Opus 5.6.

```typescript
import Anthropic from "@anthropic-ai/sdk";

const client = new Anthropic();

const response = await client.messages.create({
  model: "claude-opus-5-6",
  max_tokens: 16000,
  thinking: { type: "adaptive", display: "summarized" },
  output_config: { effort: "high" },
  messages: [{ role: "user", content: "What is 27 * 453?" }],
});

for (const block of response.content) {
  if (block.type === "thinking") {
    console.log(block.thinking);
  } else if (block.type === "text") {
    console.log(block.text);
  }
}
```

The request asks for adaptive thinking at high effort, with the thinking text made visible. The loop then separates the two kinds of content block: reasoning comes from `block.thinking` and the answer from `block.text`. `response.content` is a discriminated union, so TypeScript needs the check on `block.type` before it lets you read either property.

Once it works, try two small changes.

First, remove `display: "summarized"`. The thinking text comes back empty, because display is an opt-in and the default is omitted. That default applies to Fable 5/5.1/5.2, Mythos 5/5.1/5.2, Opus 4.7+ and Sonnet 5+, which includes Claude Opus 5.6.

Second, put `display` back and change the effort. The accepted values are `low`, `medium`, `high`, `xhigh` and `max`. Notice where the setting sits: `output_config` is its own top-level object on `client.messages.create`. The `thinking` object holds the mode and the display choice, and effort is kept apart from it.